**I have a Claude Console login, so I figured self-hosted Claude Managed Agents was included. Is that right?**

Not automatically. Self-hosted Claude Managed Agents is available by request, and the request goes to your Anthropic account team.

You can skip the request if you belong to a Claude Console organization that already has access. In that case, sign in to the Claude Console at https://platform.claude.com and switch to that organization. So check first whether one of your organizations has access, and contact the account team if none does.